If your product is meant to sound warm or conversational, ask for that voice in the prompt. One wording for it is "Use a warm, collaborative tone. Acknowledge the user's framing before answering." This kind of addition is useful on Claude Opus 4.8, whose default prose tends to be direct and opinionated, with minimal validation-forward phrasing.